Priya leads a five-person team whose checks take too long to run, break often, and still miss bugs. She wants help deciding how to check the software without slowing everyone down or creating a maintenance burden.

The testing-strategy skill in Anthropic's Engineering plugin addresses this trade-off. Its purpose is to design test strategies and test plans that balance coverage, speed and maintenance. The skill is defined in the file `engineering/skills/testing-strategy/SKILL.md` in the GitHub repository anthropics/knowledge-work-plugins. The plugin is primarily designed for Cowork, Anthropic's agentic desktop application, and also works in Claude Code. Priya installs it with two commands:

```bash
claude plugin marketplace add anthropics/knowledge-work-plugins
claude plugin install engineering@knowledge-work-plugins
```

With the plugin installed, she can describe her system and ask Claude for a strategy that weighs all three concerns.